A new product manager at a grocery delivery company inherits a OneSignal account built by someone who has since left. He needs to learn what is in it: who the customers are, how they are grouped, what has been sent, and how it performed.

The OneSignal MCP server, listed in the Claude marketplace, suits this kind of survey. According to its listing, the server gives AI agents direct access to OneSignal's customer engagement platform, and agents can explore five things there: users, segments, messages, templates, and analytics. Those five match his questions closely, with segments being the groupings of his audience.

He adds the connector with the "Add to Claude" button on its listing and then asks an agent to look through each area. The listed tools include `list_segments`, `list_messages`, `get_template`, and `get_user_identity`.